Budget season has arrived at a coworking chain, and finance wants to know how the cost of the front-desk agent will grow as booking, printing and door-access integrations add hundreds of tools next year.

The answer depends on how the Claude API requests carry those tools. Anthropic measured an issue-triage agent on an earlier model with catalogs of up to 502 tools. When every definition was loaded, cost tracked the schema tokens on each request and climbed from $0.55 to $1.02 per run. When the extra tools were marked `defer_loading` behind tool search, which loads definitions only as needed, the run cost held at $0.56 at every catalog size.

The developer therefore defers the new integrations' tools behind tool search and leaves the 3 to 5 most used tools loaded. The dollar amounts describe that triage agent and that earlier model, not the front-desk workload.